**Haven't done the reading. Can /case-brief just brief the case for me?**

It is designed not to. The `/case-brief` skill in Anthropic's claude-for-legal law-student plugin instructs Claude not to brief a case the student hasn't read. In drill-me mode, the learning style where Claude quizzes you, a holding check enforces the rule: before anything else, Claude asks you to state the holding, meaning the court's answer to the issue. The prompt reads: "You've read this case. What's the holding? One sentence." If you can't state it, the skill has Claude send you back to read the case again, because it treats a brief as a memory aid and not a substitute for reading.